Getting pull request reviews running for a Claude Team or Enterprise organization is an admin's job. It involves turning the feature on in the Claude Code settings, installing the GitHub App, and choosing which repositories the reviews will cover. These are the setup steps Anthropic lists for Code Review, which is part of Claude Code.